# Choosing a parser from what the uploader claims

A furniture maker's service inspects catalogs that staff upload to Claude. It saves each one under the reported name, sizes a buffer from the reported length, and picks a parser from the reported type.

All three inputs are untrusted. In the file frame that Inference hooks (Claude Enterprise only, file checks in beta) send to an AI security server, the caller can choose `file_name` and can influence `media_type` and `size_bytes`. None has to match the file, and Anthropic can also clean or shorten `file_name`. The bytes in `content.data` are whatever the caller sent, unchecked, and may be malformed or built to harm a parser.

A safer Python handler measures the bytes itself when `content.type` is `base64`:

```python
import base64

raw = base64.b64decode(frame["file"]["content"]["data"])
actual_size = len(raw)
```

It also uses its own temporary names and treats parsing `raw` as handling hostile input.